The owner of a small veterinary clinic asks her contract developer how long it will take to move the appointment-reminder service to the next major release of its Python library for Claude. The developer pads the estimate, assuming that a major version means rewriting every call.

For the `anthropic` Python SDK, the move from 0.x to 1.x is deliberately a small step from the last 0.x release. No method was restructured, and upgrading requires no new coding pattern. The estimate should cover three kinds of change: long-deprecated API surface was removed, the HTTP layer moved from `httpx` to its maintained fork `httpx2`, and Python 3.10 became the minimum version. Almost every required edit is mechanical, so the developer can size the job by searching the reminder service for code that touches those three areas.